The owner of a growing bookkeeping practice is deciding whether to take on three new clients. Her staff say they are stretched, but she cannot tell which clients absorb the hours or whether the load falls unevenly on one person.

The capacity features of the Dext connector for Claude give her the figures. They report time spent in three ways: by client, by colleague, or across the team. She can begin with the example question from the connector's marketplace listing, "where did the team's time actually go last month?", and then ask for the time by client or by colleague. The answer is grounded in live data from Dext, the bookkeeping automation platform. The connector requires a Dext practice account, and it shows only the practices and clients she can already see in the app.